**Waiting for a Claude message batch by checking every 5 seconds**

One way to wait for an asynchronous batch of Claude requests is polling: ask for the batch's status, stop if it is done, and otherwise sleep briefly before asking again. The Claude Cookbook's October 8, 2024 tutorial for the Message Batches API does this in Python with a 5-second pause by default. Each pass uses the beta SDK call `client.beta.messages.batches.retrieve`, and the loop exits with the batch once `processing_status` is `"ended"`. The tutorial names this function `monitor_batch`, shown here without its print statements.

```python
import time
import anthropic

client = anthropic.Anthropic()

def monitor_batch(batch_id, polling_interval=5):
    while True:
        batch_update = client.beta.messages.batches.retrieve(batch_id)
        if batch_update.processing_status == "ended":
            return batch_update
        time.sleep(polling_interval)
```